**Claude apps gateway fails to start because of a telemetry label name**

A Claude apps gateway that refuses to boot with an error naming a telemetry label may be using a reserved name. Seven exact names are off limits: `service.name`, `service.version`, `claude.deployment_mode`, `host.arch`, `os.type`, `os.version`, and `wsl.version`. So is any name with the prefix `user.`, `enduser.`, or `identity.`. Changing capitalization doesn't get around the rule, because it applies in any letter case. The label to rename is in `gateway.yaml` under `telemetry.resource_attributes`, where fixed OpenTelemetry resource attributes are set.